Quarter end is close, and Priyanka, the chief financial officer of a mid-sized fund manager, expects her team to lose days assembling the letter to investors and the deck for the partners' meeting. She wonders whether Claude could shorten that work, given that the firm's numbers sit in Hanover Park.

The Hanover Park plugin in the Claude marketplace addresses this kind of task. According to its listing, with the data easily reachable in Claude, users "can run analyses, generate investor reports, quarterly letters, slide decks and more in minutes." The listing also says users can surface insights for their partners that would previously take days to produce by hand. These time savings are the listing's own claims. For Priyanka, the route is to connect Claude with her Hanover Park data through the plugin and then request the letter and deck in Claude.